**A busy agent can hide a pending call**

While a subagent or another tool still has work to do, a Claude Managed Agents session may go on reporting `running` even though one call needs an answer from your code. A client that holds off until an idle event could leave that call unanswered, because `session.status_idle` is not guaranteed to come. This behavior belongs to sessions created with async tools, the option under which the agent works on while calls are open. In such a session, handle every tool call the moment its event shows up on the stream.